**JWKS timing for a signing key change**

The JWKS is the published set of public keys that Anthropic uses to verify JWTs from a Workload Identity Federation issuer on Claude Platform. In `discovery` and `explicit_url` modes Anthropic caches it, and a newly published key might not verify for up to 1 minute. Two timing rules avoid that window. Add the new key to the JWKS at least 15 minutes before the identity provider signs any token with it. Leave the outgoing key in the JWKS until the tokens that it signed have expired.